Moving an agent from Claude Opus 5.5 or Claude Fable 5.1 to Claude Fable 5.2 changes what counts as editing the conversation if the agent's tools arrive through the MCP connector. On the first two models, thinking blocks tolerate a server whose tool list varies between requests. Claude Fable 5.2 blocks do not, because under preserved thinking, which ties replayed reasoning to an unchanged history, a varying MCP connector tool list is treated as an edit.